Over three quarters of monthly committed code and more than nine in ten engineers are the two headline usage figures in Anthropic's customer case study of an Italian payments company. The first figure, 75%+, is the share of code landing in the company's repositories each month that was generated with Claude. The second, above 90%, is Claude Code adoption across engineering. Both numbers describe Satispay.